**Q: I'm new to the commerce-builder plugin. Am I right that the scaffold command checks the plan with me before it generates any files of code?**

Yes. In Step 2b, `/scaffold-commerce-agent` (from the commerce-builder Claude Code plugin in `anthropics/commerce-agents`) tells Claude to play the plan back in one message and get a yes before writing code. The plan covers the role or roles, the layout, the shell and client, and the identity binding per surface. It gives the status of each backend method as live, sandbox, fixture, stub (to be wired) or absent. It also states sessions, the posture (single store, marketplace or referral), the renderer mode per surface, the v1 flow index, the gates, the assumptions taken for interview questions you skipped, and the tag or commit of the reference repository.